**Q: Does `icd10_validate` only handle a single code at a time, and only check that the code is correct?**

It does more on both counts. `icd10_validate`, a tool in the ICD-10 MCP connector, validates one or more diagnosis codes, and it checks billability as well as correctness. The Healthcare MCP Tool Reference in Anthropic's Prior Authorization Review Skill (anthropics/healthcare repository) says to use it for pre-submission claim validation, meaning a check of the codes before a claim is sent. A related tool, `icd10_get_details`, also reports billability, but it describes one specific code and adds its description, chapter placement and coding guidance.